A tax-prep firm's form-lookup agent, on `claude-fable-5`, has a handler for closing tabs that checks nothing about its input. A reviewer asks what it would do with an empty identifier or one containing a newline.

The check matters because of how the browser use tool (`browser_toolset_20260801`) builds its confirmations. The API takes `input.tab_id` from Claude's call and writes `Closed tab {tab_id}` for `close_tab` or `Switched to tab {tab_id}` for `switch_tab`. That value therefore falls under the limits for a `tab_id` in `browser_state`, the block reporting open tabs: non-empty, at most 4,096 characters, with no control characters or Unicode line or paragraph separators.

When Claude's value breaks one of these, the executor (the application code running browser calls) sends an error result: error text in `content`, `is_error: true`, and no `browser_state` block.